Helen runs a week-long coding workshop, and her handouts show screenshots from one exact version of Claude Code. She had already switched off automatic updating, but last time a participant upgraded by hand on day two and his screen stopped matching the handouts. She wants the version frozen for the week.

The tool for this is the `DISABLE_UPDATES` environment variable, added in Claude Code 2.1.118. It completely blocks all update paths, and that includes a manual run of:

```bash
claude update
```

`DISABLE_UPDATES` is stricter than `DISABLE_AUTOUPDATER`, the similarly named variable she had been using. Helen sets `DISABLE_UPDATES` in the environment of the workshop machines, which must have 2.1.118 or later. Because the block is complete, it also stops her own manual updates for as long as the variable is in place.